A graduate student has gene expression readings from thousands of individual cells, collected in three separate runs. He needs to check data quality, remove differences caused by the runs themselves, and label which kind of cell is which.

The Bio Research plugin for Claude includes single-cell analysis workflows for each of these steps. It can run automated quality control on single-cell RNA-seq data, meaning RNA sequencing measured cell by cell. It also lets researchers use scvi-tools for batch correction, which adjusts for differences between runs, and for cell type annotation, which assigns labels to cells. For the student, the mapping is direct: the automated quality control handles the first question, and scvi-tools handles both the run-to-run differences and the labeling. Single-cell analysis is one of the common workflows listed for Bio Research.